**Session names in Claude Code**

A session name is a descriptive label, such as `auth-refactor`, attached to a saved Claude Code conversation. It makes the session findable in the session picker, the interactive list of saved sessions, and lets it be resumed by name. Names matter most when several tasks are underway in parallel. A session named through a CLI route or from claude.ai is reopened with `claude --resume <name>` or `/resume <name>`. A desktop-app session resumes in the desktop app.